**Q: My understanding is that someone using the MRPeasy plugin for Claude can't see more than their normal MRPeasy login lets them see. Is that right?**

Yes, that's correct. Each user of the MRPeasy plugin signs in with their own MRPeasy account, and the data visible through the plugin is limited to what that person's MRPeasy user rights allow. The plugin's read-only access spans areas such as customer orders, inventory, invoices and reports, but your rights in the MRPeasy manufacturing ERP decide how much of that you get to see. If your rights don't cover certain data, connecting through the plugin won't reveal it.